**Q: I'm new to this. How do I label every user's Claude for M365 spans as production in our gateway deployment?**

For a value shared by everyone, use the manifest. Add the `otlp_resource_attributes` key, which sets custom OpenTelemetry resource attributes, to the taskpane URL already in it. Write `&` as `&amp;`, as the manifest XML requires:

```text
https://pivot.claude.ai/?gateway=1&amp;m=excel3p-1.0.0.1&amp;otlp_endpoint=https://otel-collector.example.com&amp;otlp_resource_attributes=deployment.environment=prod
```

Placement matters. The browser sends any value after `?` to `pivot.claude.ai` each time the add-in loads, so put the key after `#` if a value names a person or team. Percent-encode any space, `&`, `#`, `+`, or `%` in a value. The add-in ignores this key for users who sign in with a Claude account.